Receiving shared-screen frames from the Zoom Meeting SDK for Windows starts with writing an object that the SDK can call. It has to override three callbacks: `onRawDataFrameReceived(YUVRawDataI420* data)`, `onRawDataStatusChanged(RawDataStatus status)` and `onRendererBeDestroyed()`. The base class for this object is `ZOOMSDK::IZoomSDKRendererDelegate`. The Zoom plugin's screen share capture example makes implementing it the first step and names its own subclass `ZoomSDKShareRendererDelegate`.

```cpp
class ZoomSDKShareRendererDelegate : public ZOOMSDK::IZoomSDKRendererDelegate {
```